A parsimonious model is the stated aim of covariate selection for secondary endpoints, so a protocol writer explains why each covariate is there and how covariates will be chosen, or indicates that specifying them is left to the statistical analysis plan (SAP). The writer also names the procedure, such as logistic regression, multiple regression, Analysis of Covariance (ANCOVA) or repeated measures mixed models, and describes the model's factors. This guidance is in Section 9.4.3 of the FDA clinical protocol template included with the clinical-trial-protocol skill in Anthropic's anthropics/healthcare repository.